In the Claude Console, the **Encryption key** setting attaches a customer-managed key (CMEK), your own registered key, to a workspace. Open the Data retention page at https://platform.claude.com/data-controls/retention, select the workspace at the top, choose the key, and save. A workspace on Anthropic-managed storage needs nothing further. For a workspace that will use customer-owned storage, connect a storage destination to the organization under **Storage destinations** before attaching the key. The attachment is permanent.